A small game studio tuned the dialogue prompts for its text adventure on Claude Opus 5.6, using the standard PHP client and `model: 'claude-opus-5-6'`. The publisher now asks that calls go through Amazon Bedrock, and a developer plans to keep the same model and simply add Bedrock's `anthropic.` prefix to its ID.

That plan fails on availability. `MantleClient`, the Anthropic PHP SDK's client for the Messages-API Bedrock endpoint, does not offer four models: Claude Opus 5.6, Claude Sonnet 5.6, Claude Fable 5.2 and Claude Mythos 5.2.

The studio has two directions. It can stay on `Anthropic\Client` and keep Claude Opus 5.6, or it can move to `MantleClient` and pick a model that the client does carry, such as Claude Opus 5.5:

```php
use Anthropic\Bedrock\MantleClient;

$client = new MantleClient(awsRegion: 'us-east-1');
// model: 'anthropic.claude-opus-5-5'
```